**Q: `GOOGLE_CLOUD_PROJECT` is exported on my machine, yet `ant` isn't using Google Cloud. What actually switches it over?**

That variable on its own doesn't. The `ant` CLI (use 1.43.0 or later) selects Claude Models on Google Cloud (Anthropic managed), the Anthropic-operated Claude API reached through a Google Cloud project, when you set the project, the workspace ID or the location, either by variable or by flag. `GOOGLE_CLOUD_PROJECT` alone is the exception.

Any of these variables triggers the switch: `ANTHROPIC_GOOGLE_CLOUD_PROJECT`, `ANTHROPIC_GOOGLE_CLOUD_WORKSPACE_ID` or `ANTHROPIC_GOOGLE_CLOUD_LOCATION`. Flags such as `--google-cloud-project` and `--google-cloud-workspace-id` do as well. If `ant` still chooses another credential, look for a setting that outranks these, for example `ANTHROPIC_API_KEY`.